An energy utility encrypts its Claude Enterprise data with its own key, and a developer there is designing failure states for a transcript viewer. What should the screen say on a day when that key cannot be reached?

With customer-managed encryption keys, the Compliance API encrypts local session transcripts under the organization's key and normally returns them like any others. While the key is unusable, whether disabled, revoked or unreachable, `GET /v1/compliance/apps/sessions/local/{session_id}/messages` answers 503 Service Unavailable for the affected pages in place of transcript content.

Two details shape the design. The API never labels such messages `not_captured`, so the viewer should show "unavailable" and avoid implying that nothing was recorded. Listing sessions and retrieving a session's metadata keep working, so the session table and detail header can still load while the transcript pane reports the error.